The `pre-meeting` skill in Anthropic's Claude for Financial Advisors plugin, which builds a client review prep document, lists six trigger phrases in its description. They are "pre meeting", "/pre-meeting", "prep for [client]", "quarterly review prep", "get me ready for my meeting with [client]" and "client meeting tomorrow". In two of them, the bracketed [client] stands for the client the advisor names.